**A hint for this turn only, never removed by the client**

An application sometimes wants to say "keep this answer short" for one turn. Inserting the line and cutting it from the next Claude API request edits the history, which breaks the prompt cache. The alternative stays in the transcript for good, with its scope limited to one turn. It runs wherever mid-conversation system messages do (Claude Haiku 5.5, Sonnet 5.5 and 5.6, Opus 4.8, 5, 5.5 and 5.6, and Fable and Mythos 5, 5.1 and 5.2), though those need no beta header and this form requires `mid-conversation-system-clear-at-2026-08-21`. The form is a system message with `clear_at: "next_user_message"`.